The Claude Code extension for VS Code also installs in other editors. Cursor is one of them, and other editors built on VS Code can take it too. Cursor has its own install link, while other VS Code-based editors can get the extension from Open VSX, a third-party extension marketplace that Anthropic doesn't endorse, maintain, or audit.